# Decision guide: choosing an input schema for a Claude Agent SDK custom tool

A custom tool is a function you define for Claude to call, and its input schema lists the arguments it accepts. The form of the schema depends on your SDK language and on how much you need to express.

**You write TypeScript.** Use a Zod schema. The handler's `args` parameter is typed from it, and `.describe()` supplies a per-field description that Claude sees:

```typescript
{ latitude: z.number().describe("Latitude coordinate") }
```

**You write Python and the arguments are simple and required.** Use a dict that maps each name to a type. The SDK does the conversion to JSON Schema.

```python
{"latitude": float}
```

**You write Python and want Claude to see what a field means.** Keep the dict and wrap the type in `Annotated`:

```python
{"latitude": Annotated[float, "Latitude coordinate"]}
```

**You write Python and need enums, ranges, optional fields or nested objects.** Give the `@tool` decorator a complete JSON Schema dict, which it accepts directly.

**One argument should be optional.** The rule has two halves in both languages: the schema declares the parameter optional, and the handler applies the default value. In TypeScript, add `.optional()` to the Zod field. In Python, the name-to-type dict treats every key as required, so switch to the JSON Schema form, omit the parameter from `required`, and read it in the handler with `args.get()`.

| Need | TypeScript | Python |
| :- | :- | :- |
| Field description | `.describe()` | `Annotated` |
| Optional field | `.optional()` | JSON Schema, omitted from `required` |
| Default value | In the handler | In the handler |